**Is `pause_turn` a guarantee that I can resume? The name certainly suggests it.**

No. With Resumable Messages enabled (a Claude API beta, header `resumption-2026-10-08`), every response has `stop_details`, but a token isn't always in it. Three stop reasons, `max_tokens`, `server_timeout` and `pause_turn`, can arrive with `stop_details.resumption` set to a type other than `available`, such as `unavailable`. Those are stops with no token.

So the stop reason alone doesn't tell you whether to resume. Look for this shape in `stop_details.resumption`:

```json
{"type": "available", "token": "..."}
```

Write the check as "type equals `available`" instead of "type isn't `unavailable`", since new types can be added. When the check fails, read `stop_reason` to choose the next step.